"Is there any way to have zero retention and our own key at once?" asks the lead developer of a plant-identification app on Claude Platform. She has just learned that her current no-storage workspace won't take a key, and she was about to give up on one of the two goals.

The option that fits is Enterprise Frontier Safeguards (EFS), which is in beta. EFS is zero data retention (ZDR), and an EFS workspace's Sealed Safety Data is written to storage that the customer owns. Her current workspace uses legacy zero data retention (Legacy ZDR), which can't share a workspace with customer-managed encryption keys (CMEK) on Claude Platform. A workspace that uses EFS can have a key attached.

She therefore needs a workspace that uses EFS, along with storage of her own for the Sealed Safety Data, and she attaches the key to that workspace.